Months ago a touring cellist let the Claude app on her iPhone use her whereabouts to find cafés near concert halls. Now home for the season, she would rather be asked again, and she has been hunting through old chats for a way to undo her choice.

The control is in the device settings. Permissions for Claude for iOS can be managed at any time by going to Settings > Claude, which shows all available permissions like Location, Calendar, and Reminders. Tapping a permission adjusts its access level. She can toggle between "While Using App" and "Ask next time" to change Claude's access, or remove the permission by choosing "Never." She taps Location and picks "Ask next time."

Health permissions are the exception. They are changed in Settings > Health > Data Access & Devices > Claude.